Huge artwork uploads are unwelcome in a print shop's Claude workspace, so a developer compares each upload's size with a limit and sorts files by type. Some requests throw an error on the comparison, and others land under a generic type.

These are file frames from Inference hooks (Claude Enterprise only; file checks are in beta), and the `file` object's descriptive fields are not guaranteed exact:

- `size_bytes` can be a value the caller reported, and it's `null` when Anthropic doesn't know the size as it sends the frame. The AI security server needs a verdict for that case.
- `media_type` is best effort: read from the bytes where possible, otherwise the caller's claimed type, and `application/octet-stream` when neither gives one.
- `file_name` is the name the caller gave or one the upload route set. A long name can be cut, usually keeping the extension, so the last characters before the extension are unreliable.